The Claude Console is what the Anthropic Console was renamed to on September 16, 2025. Its new address was platform.claude.com, replacing console.anthropic.com. Anthropic announced a transition period in which the Console would be available at both URLs until January 12, 2026, after which the older URL would redirect automatically. On January 12, 2026, Anthropic reported that console.anthropic.com was redirecting to platform.claude.com and that existing bookmarks and links would keep working.